**"Server busy reading large transcripts", status 429. Should I ask Anthropic for more quota?**

A quota increase is not what this response is about. It shares the 429 status code with throttling responses, but it is not a rate limit, it is not a limit on your organization, and it comes from no request budget.

Only one Compliance API endpoint returns it, the one that reads messages from a local session (a session run on a user's machine):

```text
GET /v1/compliance/apps/sessions/local/{session_id}/messages
```

That endpoint might send it when the session is very large. Keep it apart from true rate-limit 429s in your metrics, so that it isn't counted as evidence that your parent organization went over the shared 600 requests per minute.